**The pause between reporting an error and getting the edit**

Naming a file in a prompt does not hand Claude its contents. In a sample Messages API exchange, a user tells `claude-opus-5-6` about a syntax error in `primes.py` while the text editor tool (`str_replace_based_edit_tool`) is available. The model says that it will look at the file, issues a `view` command and stops. Progress now depends on the application, which must read `primes.py` and return the text before the model proposes its `str_replace` correction. The response marks this pause with `"stop_reason": "tool_use"`.